**Retyping someone else's bug report**

Whenever a support agent posts a bug report in Slack, Mei, a mobile developer, copies the details by hand into a fresh message for Claude. It takes time, and she sometimes drops a detail.

Claude Tag, used by mentioning `@Claude` in Slack, makes the copying unnecessary. Mei can forward the original message to a channel Claude is in, and Claude reads the forwarded content itself. The message she attaches while forwarding has two jobs: it names the deliverable, and it says what Claude should do if that deliverable isn't possible. For example:

```text
@Claude investigate this. If it's something we can fix, open a draft PR; if not, post who owns it and why it's theirs.
```

The same approach works for any existing message, such as a request a colleague posted. The destination has to be a channel that Claude is in.